**Own sessions and coordinator sessions once a pause ends**

An agent's own sessions on a self-hosted Claude Managed Agents server sit waiting after an unpause. Each one needs a message, or the answer to an open call, before it continues. Open calls are possible because custom tool calls and calls awaiting approval can remain open at `paused`. The exception is a session in which a workflow run ends. A coordinator's session, which uses the agent as a subagent, is under no such wait and can run the agent's work at once.